**If I live-share a Claude Data dashboard, I assume my coworkers can then run whatever queries they like through my connector access. True?**

No. With live sharing, a beta feature of Claude Data (formerly Claude Dashboards), colleagues see the results of the queries you have approved, and they cannot run other queries with your access. What they gain is current data: when they open the shared dashboard they see up-to-date numbers, even if they have no access to the connectors behind it. A connector here is the link to a data source, such as a warehouse or CRM.